`authorization_grant_profiles_supported` is the optional metadata field for Claude Managed Agents workload authorization grants, the agent-identity JWTs in beta by request. Adding `urn:ietf:params:oauth:grant-profile:wag` to it advertises that the authorization server supports these grants. The other addition isn't optional: `grant_types_supported` must gain `urn:ietf:params:oauth:grant-type:jwt-bearer`. Both values go into the authorization server metadata that MCP authorization defines, which Anthropic uses to discover the token endpoint.